Opening a flagged message tied to a user profile takes the right credential plus the right ID on Claude Platform. Access tokens are ruled out for this job. What can work is an Enterprise Admin API key, though only some keys and only in some organizations. The request must then say which user profile the message was sent with, and a 404 error follows if the ID is absent or belongs to another profile. Anthropic's beta Safety Cases API expects that ID in the `anthropic-user-profile-id` request header.